**One fresh container or VM per session**

Giving every session its own fresh container or VM is what Anthropic strongly recommends to organizations whose sessions execute on their own runners. The danger lies in leftovers: a shared container retains transcripts and memory, even memory that came from private channels and group DMs, and whichever session next uses that container or disk is able to both view and alter them. This warning applies to Claude Tag when it is used with a self-hosted environment.